# From a repeated task to a skill and a shared page: a Claude Code scenario

Priya produces the same kind of weekly summary with Claude Code and wants to stop rewriting her instructions. Her first idea is to add a custom tool.

Custom tools come from connecting an MCP (Model Context Protocol) server. What Priya has, though, is a set of instructions, which makes it a reusable prompt-based workflow. The fitting extension is a skill. Once written, it runs through the existing `Skill` tool and creates no new tool entry.

In some Projects and cloud Cowork sessions, Claude also has the `propose_skills` tool. It shows a card of proposed skills, which Priya can review and save to her claude.ai account. Since the tool is present in only some of those sessions, she can't count on seeing the card everywhere.

Next she wants colleagues to explore the summary. The `Artifact` tool takes an HTML file and publishes it to claude.ai as an artifact, which is a private, interactive page. Publishing has two requirements: `/login` authentication, and a Pro, Max, Ultra, Team or Enterprise plan.

Priya's company is on a Team plan, so she can share the artifact inside the organization, an option that Enterprise plans have too. A client outside the company would need a public link. On Team and Enterprise plans, public sharing requires an Owner to enable it, so she has to ask one before sending that link.